**Exporter selectors and managed settings in Claude Code**

`OTEL_METRICS_EXPORTER`, `OTEL_LOGS_EXPORTER` and the beta `OTEL_TRACES_EXPORTER` are exporter selectors: they pick the OpenTelemetry exporter that Claude Code uses for each signal. When managed settings lock the OTLP destination (v2.1.217 or later), Claude Code keeps developer-set values for these three, so a developer can still disable a signal or switch it to the console exporter. Locking them takes explicit entries in managed settings:

```json
{
  "env": {
    "OTEL_METRICS_EXPORTER": "otlp",
    "OTEL_LOGS_EXPORTER": "otlp"
  }
}
```

With more than one admin source, check how the `env` block merges. Sessions exporting to the Enterprise Admin Console's collector aren't covered by these rules.